# Decision guide: choosing a session store when you use both the Python and TypeScript Agent SDKs

A `SessionStore` is the backend to which the Claude Agent SDK mirrors session transcripts. The Claude Agent SDK for Python has reference adapters for S3, Redis and Postgres. All three are examples to copy, not packaged and not maintained as production code. A team that also runs the TypeScript SDK should check how each one relates to its TypeScript counterpart.

**If you use S3,** the Python adapter mirrors the TypeScript SDK's reference adapter in `examples/session-stores/s3/`.

**If you use Redis,** the Python `RedisSessionStore` mirrors the TypeScript reference implementation of the same name. On the Python side it depends on `redis-py` and its `redis.asyncio` client:

```bash
pip install claude-agent-sdk redis
```

**If you use Postgres,** plan for schema differences. The Python `PostgresSessionStore` is built on `asyncpg`, the native asyncio Postgres driver:

```bash
pip install claude-agent-sdk asyncpg
```

```python
pool = await asyncpg.create_pool("postgresql://...")
store = PostgresSessionStore(pool=pool)
await store.create_schema()
options = ClaudeAgentOptions(session_store=store)
```

The `options` object then goes to `query()`. The idempotent `create_schema()` call runs `CREATE TABLE IF NOT EXISTS`, and the Python schema does not match the TypeScript one:

| | Python | TypeScript |
|---|---|---|
| Table | `claude_session_store` | `claude_session_entries` (default) |
| Subpath value marking the main transcript | `''` | `NULL` |
| Time column | `mtime`, epoch milliseconds | `created_at TIMESTAMPTZ` |

To share a single Postgres table between the two SDKs, settle on one schema before doing so.